The OpenSEO plugin for Claude handles several kinds of search engine optimization (SEO) work. Its Claude marketplace listing names keyword research, competitor research, backlinks and site audits, and says users can do "much more" beyond those four. OpenSEO also connects with what the listing calls popular integrations, giving Google Search Console and Google Analytics as its examples.